**Who closes a Safety Case, us or Anthropic?**

*In Enterprise Frontier Safeguards, once we finish investigating, do we mark the case done ourselves?*

Anthropic does the closing. In Enterprise Frontier Safeguards (beta on Claude Platform), a Safety Case asks your team to investigate a set of messages, and the exchange runs through your Case bucket, the one you selected under **Safety Case and Transcript storage**.

First, Anthropic writes the Safety Case there as a JSON file, along with a Transcript file for each message that Anthropic has a copy of. Your team then investigates and writes a response file to that same bucket. After that, Anthropic closes the Safety Case. Anthropic can also write Safety Notices about your Safety Cases, so expect those as a separate kind of file.